**Q: Hi! New here. I send meeting transcripts to Claude through the API and ask who agreed to what. How can I cut down on made-up commitments and check the ones it reports?**

Two techniques for reducing hallucinations in Claude's outputs fit this job. The first is grounding the response in direct quotes, so each reported commitment rests on words that appear in the transcript. The second is verifying claims with citations, so each statement points back to the passage that supports it. A prompt might say:

```
Quote the exact lines from the transcript that show each commitment,
then cite the quote that supports each item in your summary.
```

A third technique, allowing Claude to express uncertainty, also helps minimize hallucinations. All three reduce them, which is different from guaranteeing that none occur.